While writing the "how it works" notes for a houseplant-care app, a developer reaches a gap. Each request sends the user's description of a wilting plant along with a template for the answer, and he wants to say accurately which of these is kept afterward.

The template is a JSON schema used with structured outputs on Claude Platform. For zero data retention (ZDR), the feature's eligibility is qualified, and restrictions apply to Covered Models. Prompts and Claude's outputs are not stored. Only the JSON schema is cached, for up to 24 hours since last use. In the app's terms, the plant description and the diagnosis aren't stored, while the schema's structure is cached.

The app also has a watering-reminder tool marked `strict: true`. That is strict tool use, and the same terms cover it because it uses the same grammar pipeline.